**Q: Code review passed on Monday's session, yet on Wednesday we found that checkout had been broken since then. Our Claude agent has computer use and picks the work up again each day. When should it be testing?**

At the start of every session, as well as after it implements something. For computer use agents whose work spans multiple sessions, run end-to-end verification before new work begins. Browser-based checks catch regressions left by earlier sessions that code-level review alone misses, which matches what happened to your checkout flow.

In practice, the first job of Tuesday's session would have been to open the application in a browser and walk through checkout from beginning to end. Anthropic's engineering article "Effective harnesses for long-running agents" covers this in more detail.